The `Authorization` header with the `Bearer` scheme replaces `x-api-key:` when a curl or httpx script authenticates to the Claude API with an OAuth token from the `ant` CLI. Dropping the token into the old key header is not enough. This call sends it with the version and content-type headers and no OAuth beta header:

```sh
curl https://api.anthropic.com/v1/messages \
  -H "Authorization: Bearer $(ant auth print-credentials --access-token)" \
  -H "anthropic-version: 2026-10-21" \
  -H "content-type: application/json" \
  -d '{"model": "claude-opus-5-6", "max_tokens": 1024, "messages": [{"role": "user", "content": "Hello"}]}'
```